A plumbing contractor once missed a timekeeping problem because the warning sat in a footnote at the bottom of the report, far from the technician it concerned. She wants problems shown next to the name they belong to.

That is how the payroll-prep skill in Anthropic's Small Business plugin builds its run sheet, the summary an owner reviews before approving payroll. Each person gets one block with regular, overtime and PTO (paid time off) lines plus gross pay. Flags, such as a clock-in with no clock-out, are attached to that person's block. The skill keeps them out of a separate section at the bottom because flags collected there get skipped. Its sample block:

```
Marcus Reyes
  Regular      32.0 h @ USD 34.00      USD 1,088.00
  Overtime      0.0 h
  PTO           8.0 h               $  272.00
  Gross                             USD 1,360.00
  FLAG  Thursday 3/12 — clocked in 6:40 AM, no clock-out. Hours unknown.
        Gross above excludes that shift.
```